Left at its default of `false`, `clear_tool_inputs` makes the `clear_tool_uses_20250919` strategy remove only tool results, so Claude's original tool calls stay visible in the prompt. The option controls whether the tool call parameters are cleared along with those results. It is one of the settings for tool result clearing in Claude API context editing, a beta feature enabled with the `context-management-2025-06-27` header. This edit clears the parameters too:

```json
{
  "type": "clear_tool_uses_20250919",
  "clear_tool_inputs": true
}
```